**Q: I'm new to lead scoring. What goes into the number that lead-triage gives each lead?**

A: The lead-triage skill, part of Anthropic's small-business plugin, applies a four-dimension model to each lead:

- **Engagement** covers email replies, opens and site visits recorded in HubSpot, counting the last 30 days only.
- **Company fit** compares the lead's company with the kind of customer the owner wants.
- **Urgency** looks for signs that the lead is time-sensitive.
- **Recency penalty** subtracts points if the last activity was less than 24 hours ago, because that lead was already touched today.

The result is a composite score, which the skill uses to sort the list. The scoring weights are kept in the skill's file reference/hubspot-scoring.md.